# The call-prep skill in the Common Room plugin

Anthropic's knowledge-work-plugins repository on GitHub includes a partner-built plugin for Common Room. The plugin connects Claude to Common Room's MCP server and carries ten skills for go-to-market work, among them account research, contact research, call prep and follow-up, outreach, prospecting and weekly briefings.

One of the ten is call-prep. It readies a seller for a customer or prospect call using Common Room signals, and afterwards it logs what came out of the call. Requests such as "prep me for my call with [company]", "what should I know before talking to [company]", "log my call with [company]" and "update Common Room after my meeting" trigger it.

The skill uses the term *company context* for what the user's own company sells and who it sells to (its ICP). That context is loaded only for steps that involve fit, ICP or positioning, and plain lookups go without it. The first place to look is `Me.company`, which holds the name, domains and a summary. If it is empty, Claude is told to look the company up as an Organization, then search the web, and, if neither helps, ask the user once per session.

The prep document has seven possible sections:

- Meeting Context
- Company Snapshot (4–6 bullets)
- Attendee Profiles (3–4 bullets each)
- Signal Highlights (top 3 signals)
- Talking Points
- Likely Topics / Objections to Prepare For
- Recommended Call Outcome

A section appears only when real data backs it. Claude is instructed never to invent deal context, meaning proposals, competitor comparisons, pricing, trial terms or objections that a tool call did not return. When data is sparse, the document shows what was returned plus web findings, lists the gaps and says what can be looked up next.